Priya leads a small team that builds internal tools, and her developers now let Claude Code act through connected tools. During planning she asked whether a ready-made add-on existed that puts some oversight around an AI coding agent, so the team wouldn't have to build it themselves.

One candidate is Sosa Governor, a plugin listed in the Claude marketplace at https://claude.com/marketplace/plugins/sosa-governor. Its listing describes it as SOSA governance for Claude Code. The acronym SOSA stands for four words: Supervised, Orchestrated, Secured, Agents.

To get it, Priya opens that marketplace page and uses the "Add to Claude" link. The listing says the plugin contains one skill, named sosa-governor, and three hooks, which are steps that run at set moments during a session.